**`code_execution_20260120` and the 20260318 web fetch tool**

`code_execution_20260120` is a version of the code execution tool that the Anthropic TypeScript SDK began supporting in release 0.105.0 on 2026-06-18. That release also changed streaming so that partial tool JSON input was parsed lazily. The 20260318 web fetch tool gained support afterward, in release 0.107.0 on 2026-06-29.